A computer science student runs a security scan on her capstone project and sees a field of dots. She wants to tell which code has been looked at.

This is the map in the `claude-security --tui` view of the Claude Security plugin for Claude Code. Each file is a tile, and a longer file has a larger tile. In a very large repository, a tile is a folder.

Faint dots are code that no agent has read, orange dots are lines an agent is reading now, and strong dots are lines already read. Blue dots mark files an agent is searching now. The symbol `✻` is an agent, and `◆` is a lead, a place in the code that a researcher agent reported. A ring or a label with an ID is a candidate, a possible flaw that verifier agents vote on.